**I left a Claude Tag thread alone for a while and heard the sandbox gets shut down. Does that mean the session is gone and I have to explain everything again?**

Not necessarily. The sandbox, the environment where a Claude Tag session does its work, is released after a quiet period, but the conversation itself stays in the Slack thread. Reply in that same thread later and the session continues, with no `--continue` or `/resume` command of the kind Claude Code uses. One limit applies: a later reply continues the session only for as long as the session is kept. Make sure you reply in the original thread, since a session stays attached to the thread it started in.